**The Streamable HTTP GET endpoint after SEP-2575**

The HTTP GET endpoint of Streamable HTTP, the Model Context Protocol (MCP) HTTP transport, carried server-to-client messages. SEP-2575, a Final proposal created 2025-06-18 to make MCP stateless, removes that endpoint in its version of the protocol. All communication uses POST instead. A client that wants notifications outside a specific request calls the `subscriptions/listen` RPC, which replaces the endpoint. The current MCP specification, not this preserved SEP, is the authority on requirements.